**A tool in my MCP App view kicks off a job that can run for a couple of minutes. Can it just await the result?**

It can't wait that long. An app tool, one your view registers for Claude to call, has 45 seconds to respond, and the time the user spends on approval doesn't count toward that. When the limit passes, Claude receives an error result saying that the view didn't respond and that the action might have happened.

Split any work that can run longer across two tools. The first starts the job and returns immediately. The second, registered in the view as well, reports the outcome when Claude calls it.